**Troubleshooting: "Tool Input Still Arrives Late. Is My Platform Unsupported?"**

**Symptom.** A streamed Messages API request to Claude includes a user-defined tool with a large parameter, and the first fragment of that parameter takes a long time to appear. The developer suspects that fine-grained tool streaming, the feature that removes server-side buffering and JSON validation of tool input, is missing from their cloud.

**Check the platform.** Lack of support is not the cause on any of these: the Claude API, Microsoft Foundry, Amazon Bedrock, Amazon Bedrock (bedrock-runtime), Claude Platform on AWS, Claude Models on Google Cloud (Anthropic managed), and Claude Models on Google Cloud (Google managed). Moving among the three Amazon offerings, or between the two Google Cloud variants, neither adds nor removes the feature.

**Check the tool definition.** The `eager_input_streaming` field must be `true` on each tool that needs the behavior. Omitting it yields standard buffered streaming, unless the request sends the `fine-grained-tool-streaming-2025-05-14` beta header. An explicit `false` keeps buffering even with that header.

**Check the request.** Streaming has to be enabled on the request itself.

**Follow-up question: what is the data handling status once the field is on?** For the `/v1/messages` endpoint, fine-grained tool streaming has a HIPAA status of Eligible, meaning that it is eligible for HIPAA readiness. It is also eligible for zero data retention on that endpoint, although Covered Models are subject to restrictions.